**Did the exchange work? Two things to look for in the response**

After posting an AWS STS identity token to the Claude API's `/v1/oauth/token` endpoint, a developer can judge the outcome from the response. A working Workload Identity Federation setup returns a token beginning with `sk-ant-oat01-` and a number counted in seconds. The token is in the field `access_token`, and the number is in `expires_in`.